An independent historian with no institution behind him wanted to search scholarly literature from inside Claude, and he asked what it would cost and whose account would be charged.

For the OpenAlex connector for Claude, which searches the OpenAlex index of scholarly research, the marketplace listing sets out the terms. The user signs in with a free OpenAlex account, and the connector then runs on that user's own API budget. Each day, $1 of usage is free. More is available through prepaid usage or a plan. The historian's steps are to add the connector to Claude, sign in with a free OpenAlex account, and work within the $1 daily free allowance, moving to prepaid usage or a plan if he needs more.